**A shell command that is stopped without a prompt**

A shell command that doesn't run, with no question put to the user, can be the result of a flag from the inference provider. In Claude Desktop 19.39161.1 or later on Amazon Bedrock Mantle, Claude tab sessions send Claude's shell commands to the provider for review, and a flagged one is not run or offered for approval. This is how the Manual mode review treats flagged commands.